**We're moving a prototype from the Claude API over to Claude on a cloud platform. Do I repeat the same Console key routine for that side?**

No. Creating a Developer API key in the Claude Console, by opening the API keys page and clicking **Create key**, is the procedure for the Claude API. A Developer API key is the secret that lets your code call Claude there, and the SDK and CLI read it from `ANTHROPIC_API_KEY`.

When you use Claude through a cloud platform, follow that platform's own authentication steps instead. For your migration, treat authentication as something to set up according to the cloud platform's instructions rather than as a second pass through the Claude Console steps.